During a code review, a junior engineer admits that he copied a Zoom request path out of a sample workflow. His reviewer asks whether a sample is the right place to get a path, and where he should have looked instead.

The rest-api skill of the partner-built Zoom plugin for Claude separates the two jobs. Its Clips reference file, `clips.md`, is meant for endpoint discovery and inventory: finding out which Zoom Clips API operations exist and what their methods and paths are. The skill's `examples/` folder (`../examples/` from the reference file) is for orchestration patterns, the ways calls are combined into a workflow, and it is not the canonical source of path names.

The engineer can keep using the examples for the pattern, but he should check each path against `clips.md`, whose paths are generated from the official Zoom API Hub `paths` object.